`managed-only` is one of four values of the `instructionFiles` option in Claude Code's agents-md mod. In this mode the mod's `prompt.context` hook, which receives the list of instruction files, has a matcher that fires when a file of kind `project`, `local` or `user` is present. The hook then answers the list without those three kinds. Of the five kinds the engine uses, that leaves `managed` (the organization's managed `CLAUDE.md`) and `memory`.